A running coach app has a message builder with a branch that labels function output with the role `tool`, a pattern its developer learned on another API. The app now has to send a pace calculation back to Claude.

The Claude API has no special `tool` or `function` role. Tool use is part of the ordinary `user` and `assistant` messages, which contain arrays of `text`, `image`, `tool_use` and `tool_result` blocks. An `assistant` message holds AI-generated content and `tool_use` blocks, which are Claude's calls. A `user` message holds client content and `tool_result` blocks, which are the answers.

```json
{
  "role": "user",
  "content": [
    {
      "type": "tool_result",
      "tool_use_id": "toolu_01A09q90qw90lq917835lq9",
      "content": "5:20 per km"
    }
  ]
}
```

The builder should emit this message immediately after the assistant message that made the call. Within its content array, `tool_result` blocks come first and any text follows them.